**Q: What sequence of events should I expect from a streamed Claude response? I'm writing a handler for Claude on Vertex AI and want to know the order up front.**

With streaming enabled, Claude sends six event types in this order:

1. MessageStart: a new message is being sent.
2. ContentBlockStart: a new block containing text, tool use, or other content begins.
3. ContentBlockDelta: a chunk of the generated text. This event repeats.
4. ContentBlockStop: the current content block has been completed.
5. MessageDelta: the current message is complete.
6. MessageStop: information about the current message has ended.

Your handler should expect many ContentBlockDelta events in a row, since they carry the text piece by piece. The whole sequence is part of a single request to Claude.